Can a user-defined tool be strictly validated and also be callable from sandbox code? In the Claude API it can't: once such a tool has `strict: true`, its `allowed_callers` array can't list a code execution caller. Can a tool load on demand and also mark a prompt-cache breakpoint? That is ruled out too, since `cache_control` can't sit on a tool that has `defer_loading: true`. These two cases are the only exceptions to combining optional tool definition properties on one entry of the `tools` array, as long as each property is available for that kind of tool.